An agent that offers a different tool list on each turn can lose its cached grammar even though its output schema never changes. On Claude Sonnet 5.5, on other models numbered 5.5 or lower and on Claude Mythos Preview, adding or removing a tool has this effect whenever the request relies on both tool use and structured outputs. The Claude API treats the changed set of tools as a cause of cache invalidation for the grammar cache, which holds the compiled form of the JSON schema.